Priya, a junior in-house lawyer, dislikes a vendor's payment clause and wants to delete it and paste in her company's own wording. She wonders whether that is the cleaner approach.

The vendor-agreement-review skill, part of the commercial-legal plugin in Anthropic's claude-for-legal GitHub repository, instructs Claude to do the opposite: edit at the smallest possible granularity. A redline, meaning the marked-up changes sent to the other side, is in the skill's words "a negotiation artifact, not a rewrite."

The skill gives its reasons. Replacing a clause wholesale signals "we threw out your drafting." It is aggressive, it makes the counterparty re-read the entire clause, and it discards the parts of their drafting that were fine. For Priya's clause, Claude's default under the skill is the smallest edit that achieves her team's playbook position, leaving the vendor's acceptable language in place.